**Agent Skills: comparing agentskills.io with the anthropics/skills repository**

Skills are folders of instructions, scripts and resources that Claude loads dynamically. According to the README of Anthropic's GitHub repository anthropics/skills, they teach Claude how to complete specific tasks in a repeatable way, such as creating documents with a company's brand guidelines, analyzing data using an organization's specific workflows, or automating personal tasks. Material about skills is divided between the repository and the site agentskills.io.

| | anthropics/skills on GitHub | agentskills.io |
|---|---|---|
| Role | Anthropic's implementation of skills for Claude | The site the README names for information about the Agent Skills standard |
| The specification | Only a pointer, in `spec/agent-skills-spec.md` | Located at https://agentskills.io/specification |

**What the repository holds.** Its skills demonstrate what is possible with Claude's skills system. They range from creative applications (art, music, design) to technical tasks (testing web apps, MCP server generation) to enterprise workflows such as communications and branding.

**What it has stopped holding.** The Agent Skills specification itself is absent from the repository's spec file. Apart from its title, `spec/agent-skills-spec.md` consists of one line saying that the spec is now located at https://agentskills.io/specification.

A developer who wants to look at a skill for testing web apps would therefore browse the repository's folders, while one who wants to read the specification would go to the agentskills.io address.